An internal tools programmer at a bicycle repair chain has a complaint from an agent: a half-filled booking form gets wiped whenever she returns to an earlier customer. His Zoom Contact Center web app resets its data every time an engagement becomes active.

The Zoom plugin, a partner-built Claude plugin in anthropics/knowledge-work-plugins, avoids this in its Contact Center web example. State lives in a JavaScript `Map` called `stateByEngagement`, keyed by engagement ID, and `currentEngagementId` records which engagement is active.

```javascript
const stateByEngagement = new Map();
let currentEngagementId = "";

function ensureState(id) {
  if (!stateByEngagement.has(id)) {
    stateByEngagement.set(id, { notes: "", formDraft: {} });
  }
  return stateByEngagement.get(id);
}
```

The `has` check is what solves his bug. `ensureState(id)` writes the default `{ notes: "", formDraft: {} }` only when the ID has no entry yet, and then returns the entry, so an existing draft survives a repeat call.